Marcus, a mobile developer, wants a dependency audit to run on its own, apart from the long debugging conversation he has going. So far he has been opening a second terminal and pasting the audit steps by hand.

A Claude Code skill with `context: fork` in its frontmatter does this for him. Claude Code starts a new subagent of the type named in the `agent` field and hands it the skill content as its prompt:

```yaml
---
name: dependency-audit
description: Audit project dependencies
context: fork
agent: general-purpose
---

Read the dependency manifest, list every direct dependency,
and report the ones no source file imports, with file references.
```

The subagent works in isolation and doesn't see the conversation history. Marcus therefore writes instructions that stand on their own, with no phrases like "the library we discussed."